A business intelligence specialist at a shipping company labels every monthly column in her Claude report "last 30 days". A colleague points out that the figure for Chat and Cowork unified does not always match that label.

The Claude API's Get Activity Summaries endpoint (`GET /v1/organizations/analytics/summaries`) counts users with activity in Chat and Cowork unified in three fields:

- `chat_cowork_unified_daily_active_user_count`: the requested day
- `chat_cowork_unified_weekly_active_user_count`: the 7-day rolling window
- `chat_cowork_unified_monthly_active_user_count`: the 28-day rolling window

The monthly window becomes 30 days when the request filters by `rbac_group_id`, which scopes it to a role-based access control group. She labels the column 28 days for the organization and 30 days for group views. All three fields are omitted where Chat and Cowork unified is not available. Access requires a Claude Enterprise plan and an API key with the `read:analytics` scope.